**I'm watching events from a Claude Managed Agents session and want to log when someone lifts the spending cap. I can't find a "removed" boolean anywhere. What do I look for?**

No separate removal flag exists. When a session budget (the hard spend ceiling set at creation) is removed, the `session.updated` event carries `budget: null`, mirroring the `budget: null` sent in the update. Your handler should treat that null value on `session.updated` as the removal notice.

Two consequences are worth recording in the same log line. If the session was paused with `stop_reason: budget_reached`, removal resumes the paused work automatically. Removal is also permanent for that session, since a removed budget can never be re-added.